**Passing a version, betas or a workspace when creating a vault**

A request that creates a vault in the Claude API's Managed Agents beta can carry an API version, a list of beta values and a workspace ID in its headers. The version is a string sent as `anthropic-version`, the list is an array of AnthropicBeta values sent as `anthropic-beta`, and the workspace ID is a string sent as `anthropic-workspace-id`. Create a Vault (`POST /v1/vaults`), which makes a credential store for agents, treats each of these headers as optional.